To enter a Zoom meeting from an SDK-based integration, an application generally has to identify the meeting, present a signature produced on the server, state whether it is joining or starting, and supply a passcode when one is required. The partner-built Zoom plugin for Claude, in its REST API skill, lists these as the usual inputs of the Zoom Meeting SDK: `meetingNumber` for the meeting id, the server-side Meeting SDK signature, `role`, and the passcode where needed.